**Q: My team runs Claude on Google Cloud, the Anthropic managed option. How would I create an environment there, and how do I tell it which project and workspace to use?**

On Google Cloud (Anthropic managed), the project and the workspace ID are both part of the URL path for the beta Create Environment call, and the location segment is `global`. Authentication is a bearer token produced by `gcloud auth application-default print-access-token`:

```bash
curl https://claude.googleapis.com/v1/projects/$ANTHROPIC_GOOGLE_CLOUD_PROJECT/locations/global/workspaces/$ANTHROPIC_GOOGLE_CLOUD_WORKSPACE_ID/invoke/v1/environments \
    -H 'Content-Type: application/json' \
    -H 'anthropic-version: 2026-10-21' \
    -H 'anthropic-beta: managed-agents-2026-04-01' \
    -H "Authorization: Bearer $(gcloud auth application-default print-access-token)" \
    -d '{"name": "python-data-analysis"}'
```

The request is a POST, and the usual endpoint path `/v1/environments` follows the `/invoke` segment at the end of the URL. The bearer value is a Google Cloud access token, where the direct Claude API call would carry an Anthropic API key.